# The Four Claude Model Tiers

Anthropic offers Claude in four model tiers: Claude Fable, Claude Opus, Claude Sonnet and Claude Haiku. A developer calling the Claude API selects among them by setting the `model` parameter on each request. The tiers trade capability against speed and price in different proportions, so each has its own kind of work.

**Claude Haiku** is the fastest tier and the one with the lowest cost. It is optimized for speed and cost efficiency rather than maximum intelligence. That profile fits jobs that arrive in high volume and have low complexity, such as classification, extraction and routing.

**Claude Sonnet** balances intelligence, speed and cost. Because of that balance, it works well for most production work.

**Claude Opus** is the most capable of the three core model families, which are Opus, Sonnet and Haiku. Among those three it is also the slowest and the most expensive. Deep reasoning, complex analysis, multi-step coding and nuanced writing are the tasks it is meant for.

**Claude Fable** sits above Opus as Anthropic's most capable tier and is built for the toughest challenges. Its cost is higher than that of Opus, so it should be reserved for work where the extra capability is worth paying for.

The phrase "most capable" therefore applies at two levels. Opus leads the three core families, while Fable leads all four tiers. A short way to remember the lineup is Haiku for volume, Sonnet for daily work, Opus for hard problems and Fable for the highest available capability.